**Moving fallback-enabled requests into a Claude API batch**

A team copies its real-time Claude API requests into a batch unchanged and hits a failure. If a `server-side-fallback` beta was in use, the batch is never created: a 400 error comes back and identifies the request at fault. If no such beta was in use, the problem surfaces in the output, where that request appears as an errored result. Both symptoms trace to one setting that batches don't accept, `fallbacks`, which has to be left out of batch requests.